Extra `anthropic-beta` header values can be sent for a single Claude skill, on top of the `betas` set on the Anthropic Terraform provider itself. When nothing else changes, editing those values is an in-place update of the resource. Should the API stop accepting one of them, the fix is to correct the values and then apply with the command below. The values live in the optional `betas` list of the `anthropic_beta_skill` resource.

```shell
terraform apply -refresh=false
```